The identity provider's token is mounted and every federation variable is exported, yet a tax-form glossary bot still seems to sign in some other way. Its developer needs a checklist of what could be winning.

The Anthropic SDK walks five credential sources in order and stops at the first one that yields a credential:

1. A constructor argument (API key, access token, or credentials).
2. `ANTHROPIC_API_KEY` or `ANTHROPIC_AUTH_TOKEN`.
3. `ANTHROPIC_PROFILE`, which names a configuration profile.
4. The Workload Identity Federation (WIF) variables: `ANTHROPIC_FEDERATION_RULE_ID`, `ANTHROPIC_ORGANIZATION_ID`, and `ANTHROPIC_IDENTITY_TOKEN_FILE` or `ANTHROPIC_IDENTITY_TOKEN`.
5. The active profile.

WIF, which exchanges the provider's JWT for a short-lived token, sits fourth, so three sources can preempt it and only the active profile ranks below. The developer checks the client constructor first, then the key and token variables, then the profile variable, and removes whichever one is present.